The `vault_ids` array hands credentials to a Claude Managed Agents session by reference. Each entry is a vault ID beginning with `vlt_`. Vaults supply MCP credentials that refresh automatically, and `environment_variable` secrets that are substituted at egress. The field is optional and create-only: an update request that sets it is rejected. In TypeScript:

```ts
const session = await client.beta.sessions.create({
  agent: agent.id,
  environment_id: environmentId,
  vault_ids: [vaultId], // vlt_*
});
```